The Claude Platform release notes and features overview are where to look for latency options for the Claude API that are not yet on a team's list. In the release notes, the relevant entries are those dated since the model the code currently runs was released. Each find is sorted by what it changes: a request and display setting leaves what the model can do unchanged, a loop and output change alters what the model sees or writes, and a tradeoff exchanges dollars, capability or answers for seconds. Every find still needs an eval run.